# Q&A: Customizing and Deploying the Claude Customer Support Agent Quickstart

The Claude Customer Support Agent is a quickstart in the GitHub repository `anthropics/claude-quickstarts`. It is a customer support chat interface powered by Claude that uses Amazon Bedrock Knowledge Bases for knowledge retrieval.

### I just cloned the Claude Customer Support Agent and want to change how it looks. Where do I even start?

The Claude Customer Support Agent quickstart builds its interface on shadcn/ui components, and its README points to several places for changes. The UI components live in the `components/ui` directory, so edit them there. The theme can be adjusted in `app/globals.css`. For layout and functionality, you customize the individual component files. Which location you open depends on whether you are changing a shared UI component, the overall theme, or how one part of the app is arranged and behaves.

### Is it true that the support agent ships with fixed colors, so a new color scheme means forking the theme system?

No. In the Claude Customer Support Agent quickstart, theme colors and styles sit in one editable file, `styles/themes.js`. It exports a `themes` object in which a theme, such as `neutral`, holds a `light` set and a `dark` set of colors:

```javascript
// styles/themes.js
export const themes = {
  neutral: {
    light: {
      // Light mode colors for neutral theme
    },
    dark: {
      // Dark mode colors for neutral theme
    }
  },
  // Add more themes here
};
```

You can modify an existing theme by adjusting its color values in this file, or add further themes alongside `neutral`.

### Steps to put the Claude support chat app on AWS Amplify?

The README for the Claude Customer Support Agent quickstart gives this order:

1. Open the AWS Console and select Amplify.
2. Click "Create new app".
3. Pick GitHub, or your preferred provider, as the source.
4. Choose the repository.
5. Edit the YAML file that holds the build settings.
6. Create a new service role or use an existing one.
7. Add your environment variables under "Advanced settings".
8. Click "Save and deploy".

The last click starts the deployment process.

### I've used Amplify before, and I'm curious what commands this support agent's build file runs. Can you walk me through it?

The AWS Amplify YAML file for the Claude Customer Support Agent quickstart is marked `version: 1` and has two phases. The preBuild phase runs `npm ci --cache .npm --prefer-offline`. The build phase runs the Next.js build first and then appends four variables to `.env`:

```yaml
version: 1
frontend:
  phases:
    preBuild:
      commands:
        - npm ci --cache .npm --prefer-offline
    build:
      commands:
        - npm run build # Next.js build runs first
        - echo "ANTHROPIC_API_KEY=$ANTHROPIC_API_KEY" >> .env
        - echo "KNOWLEDGE_BASE_ID=$KNOWLEDGE_BASE_ID" >> .env
        - echo "BAWS_ACCESS_KEY_ID=$BAWS_ACCESS_KEY_ID" >> .env
        - echo "BAWS_SECRET_ACCESS_KEY=$BAWS_SECRET_ACCESS_KEY" >> .env
```

The order matters when you read it: `npm run build` comes before all four `echo` lines.

### My understanding is that the Amplify config for the support agent takes its output from the `.next` folder. Correct?

Yes. The AWS Amplify YAML file for the Claude Customer Support Agent quickstart sets the artifacts `baseDirectory` to `.next` and selects files with the pattern `"**/*"`. A separate `cache` block lists two paths, `.next/cache/**/*` and `.npm/**/*`. Both blocks sit under `frontend`, at the same level as `phases`. With the other keys omitted, they look like this:

```yaml
frontend:
  artifacts:
    baseDirectory: .next
    files:
      - "**/*"
  cache:
    paths:
      - .next/cache/**/*
      - .npm/**/*
```

### The AWS key names in this project have an odd extra letter at the front. That's a typo I should fix before deploying, isn't it?

It is deliberate, so leave it in. According to the README of the Claude Customer Support Agent quickstart, AWS doesn't allow keys in Amplify to start with "AWS", which is why a "B" was put in front of them. When you deploy on AWS Amplify, click "Advanced settings" and add these three environment variables with your own values:

```
ANTHROPIC_API_KEY=your_anthropic_api_key
BAWS_ACCESS_KEY_ID=your_aws_access_key
BAWS_SECRET_ACCESS_KEY=your_aws_secret_key
```

Only the two AWS variables carry the prefix. `ANTHROPIC_API_KEY` keeps its name unchanged.

### I let Amplify create a new role for me while deploying the support agent. Is there anything left to do so it can reach Bedrock?

Yes, one permissions step follows the deployment of the Claude Customer Support Agent quickstart when you chose a new service role. Go to your deployments page, select the deployment you just created, and click "App settings". Copy the Service role ARN shown there. Next, open the IAM (Identity and Access Management) console, find that role, and attach the "AmazonBedrockFullAccess" policy to it. Attaching this policy gives the Amplify app the permissions it needs to interact with Amazon Bedrock.

### How does the support agent decide whether to show the side panels?

A `config.ts` file in the Claude Customer Support Agent quickstart controls that by reading two environment variables:

```typescript
const config: Config = {
  includeLeftSidebar: process.env.NEXT_PUBLIC_INCLUDE_LEFT_SIDEBAR === "true",
  includeRightSidebar: process.env.NEXT_PUBLIC_INCLUDE_RIGHT_SIDEBAR === "true",
};
```

`Config` is a type with two boolean fields, `includeLeftSidebar` and `includeRightSidebar`. Each field is true only when its variable equals the string "true". Set `NEXT_PUBLIC_INCLUDE_LEFT_SIDEBAR` to "true" for the left sidebar and `NEXT_PUBLIC_INCLUDE_RIGHT_SIDEBAR` to "true" for the right one. Any other value, or an unset variable, makes the matching field false.

### Am I right that the "full" scripts in the support agent do nothing different from the plain dev and build commands?

That's right. In the Claude Customer Support Agent quickstart, the full app with both sidebars is already the default. `npm run dev` runs that version and `npm run build` builds it. The command `npm run dev:full` is the same as `npm run dev`, and `npm run build:full` is the same as `npm run build`. Either spelling gives you the layout with the left and right sidebars included.

### We only want the chat box, none of the panels around it. Do I have to set variables by hand every time?

No. The `package.json` of the Claude Customer Support Agent quickstart includes scripts that set the appropriate environment variables before running or building the app. For the chat area alone, use `npm run dev:chat` in development and `npm run build:chat` to build. The layout-specific scripts are:

| Layout | Development | Build |
|---|---|---|
| Left sidebar only | `npm run dev:left` | `npm run build:left` |
| Right sidebar only | `npm run dev:right` | `npm run build:right` |
| Chat area, no sidebars | `npm run dev:chat` | `npm run build:chat` |

### Since it comes with deployment instructions, the Claude Customer Support Agent is production-ready and supported, yes?

No. Its README calls the Claude Customer Support Agent quickstart a prototype provided on an "as-is" basis and says it is not intended for production use. The software is offered in pre-release, beta or trial form, may contain bugs, errors or inconsistencies, and may not be suitable for mission-critical environments. No warranties or guarantees are provided, expressed or implied, and support may be limited or unavailable. The README adds that the developers are not responsible for issues, data loss or damages resulting from its use, and that you use it at your own risk.